**My memory store has grown a lot, and I really only care about the documents under one folder. Can the Claude API filter the listing, or do I have to pull everything and sort it out myself?**

The API can filter it for you. List Memories (`GET /v1/memory_stores/{memory_store_id}/memories`, in beta) accepts a `path_prefix` query parameter and returns only the memories whose path starts with that value, such as `/notes/`. If you leave `path_prefix` out, you get the whole store.

```bash
curl "https://api.anthropic.com/v1/memory_stores/$MEMORY_STORE_ID/memories?path_prefix=/notes/" \
    -H 'anthropic-version: 2026-10-21' \
    -H 'anthropic-beta: agent-memory-2026-07-22' \
    -H "Authorization: Bearer $ANTHROPIC_API_KEY"
```

One warning applies: the prefix appears in request URLs, so do not include secrets or personally identifiable information in it. The value must also end with `/`.